**Q: Every turn started failing right after we enabled web tools on self-hosted Claude Managed Agents, even for agents that weren't searching. Requests go through a model gateway. Related?**

Quite possibly. When a model gateway rejects the `web_search` and `web_fetch` tool definitions, every turn fails for agents that use the default toolset. The gateway has to pass both definitions along unchanged to a provider that runs them. Ask the gateway's owner to confirm that it does this for both tools, a confirmation that belongs before web tools are turned on. Also verify that the inference provider behind the gateway supports the web tools that you need.